The Spark persona classification in the Common Room plugin's Contact Signals guide defines five contact personas, among them the Champion, the Economic Buyer and the Technical Evaluator. A Champion is a daily user who advocates internally. An Economic Buyer holds budget authority and may not use the product directly. A Technical Evaluator evaluates fit and integration and influences technical decisions. The partner-built plugin is in Anthropic's knowledge-work-plugins repository.